Claude's voice mode works best with a few habits. Start somewhere quiet, because hands-free mode, the default in which Claude listens continuously, performs best when it detects only one voice. In noisy or crowded places, switch to push-to-talk, where you hold a button while speaking. Talk naturally; slowing down or adding artificial pauses is unnecessary. It can help to ask the parts of a multi-part question one at a time. If Claude heads in the wrong direction, start talking and it will stop and listen.